Latency jumped on Tuesday afternoon, and a backend developer wants to see what was recorded in Datadog around that time, newest first.

He is looking for events, and the endpoint reference in the `datadog-api` skill of Anthropic's claude-tag-plugins repository offers both API versions. In v1, `GET /api/v1/events` queries the event stream with `start` and `end` in Unix seconds, plus `priority`, `sources`, `tags` and `unaggregated`.

In v2, `POST /api/v2/events/search` takes a flat body with a filter, a sort order and cursor paging:

```
{"filter":{"query","from","to"},"sort":"-timestamp","page":{"limit","cursor"}}
```

`GET /api/v2/events` runs the same v2 search through query parameters such as `filter[query]`, which need `curl -g` or percent-encoding. Time formats differ between versions, because v2 filter objects accept `now-1h`, ISO-8601 or Unix milliseconds.